`session_thread_id` selects which thread a `user.interrupt` is aimed at in Claude Managed Agents (beta). A thread is one agent's context-isolated event stream inside a session. With dynamic workflow runs open, the field produces these outcomes:

- **Omitted:** the agent's current turn stops.
- **Set to the primary thread:** the agent's current turn stops, the same as when it is omitted.
- **Set to a thread of a workflow run:** nothing stops.

No value of the field makes the interrupt end a workflow run.